**Parsing the result of listing RBAC Groups**

Code that reads a Claude Enterprise tenant's groups from the Claude API has to handle three top-level values: an array, a boolean, and a value that can be either a string or null. In the response of `GET /v1/organizations/rbac_groups` (List RBAC Groups), the array holds `RBACGroup` objects and is named `data`, the boolean is named `has_more`, and the nullable string is named `next_page`. Access to the RBAC Groups API is restricted to Claude Enterprise organizations.